**`HTTPS_PROXY`, `HTTP_PROXY` and Claude apps gateway sign-in**

`HTTPS_PROXY` and `HTTP_PROXY` add a condition to Claude Code sign-in whenever they apply to the Claude apps gateway host. One of two things must be true: the proxy's hostname resolves to private addresses, or the gateway host is listed in `NO_PROXY` on developer machines. Watch for the lowercase variable as well. If those machines also set `no_proxy`, add the gateway host there too, or model requests still go through the proxy.